# Architecture review minutes: a spreadsheet analysis feature on Claude Opus 4.7

**Topic.** The team must decide where analysis code runs for a Claude API feature that uses Claude Opus 4.7, and how each option is billed.

**Option A: the bash tool.** Anthropic publishes this tool's schema, but it is a client tool, so our application runs each call. Requests with client-side tools are priced like any other Claude API request. We would pay for total input tokens, which include the `tools` parameter, and for output tokens.

**Option B: the code execution tool.** This is a server tool that runs Python and Bash code in a sandboxed container on Anthropic's infrastructure, with no handler code on our side. Server-side tools can add usage-based charges beyond tokens, and code execution has its own rates of that kind.

**Raised in discussion.** Product asked about later adding the web search tool for market data. It is also a server tool, and each search performed is charged in addition to token costs.

**Common to both options.** Any request that uses `tools` automatically receives a special system prompt from the API that enables tool use. Those tokens are added to normal input and output tokens in the total cost. Claude Opus 4.7 has the largest such prompt in Anthropic's pricing table: 675 tokens when `tool_choice` is `auto` or `none`, and 804 when it is `any` or `tool`. Both figures assume at least one tool.

**Actions.**

1. Model Option A as tokens only on the Claude API bill.
2. Model Option B as tokens plus code execution usage.
3. Put 675 tokens per request in both forecasts, or 804 where `tool_choice` is `any` or `tool`.